A product manager schedules a series of meetings about an unannounced launch and writes the agenda into each invitation. Her team's launch emails carry a restricted tag that Claude for Outlook refuses to read, so she assumes the meeting entries get the same treatment.

They do not. Sensitivity label blocking, available on Enterprise plans to members signed in with an account in their Claude organization, makes Claude for Outlook check Microsoft Purview labels on email. It reads a received email's label through Microsoft Graph and a draft's label from Outlook. Calendar items, meaning meetings and events, are not checked. If she wants the agenda covered by label blocking, she can send it in an email that has a blocked label and keep the details out of the calendar entry.